**Q: Where do I open the setup wizard? I run an organization in Claude for Government and I've been hunting around for it.**

Look for a banner in the organization admin portal. Until setup of a Claude for Government organization is complete, the portal displays the message **A few steps remain before your team can use Claude**. That banner contains a **Resume setup** control, and clicking it opens the organization setup wizard, the guided flow that takes owners through the remaining setup items. If the banner isn't showing, every required item is currently complete, because the banner goes away at that point.